"When am I free this week for a 30-minute meeting?" and "Schedule a dentist appointment for next Friday at 10 AM" are both requests that Claude on iOS can act on. For the first, it looks through existing events for open time; for the second, it creates the event. Repeating events, like a standup each Monday, are possible too. Whether an event can be edited is tied to whether the user owns it. These abilities come from the Claude iOS app's Calendar integration, for which Claude asks for calendar access when it doesn't yet have it.